# Strings or objects: three fields with a short form and a long form

Several fields in the Claude Managed Agents API (beta, `managed-agents-2026-04-01`) accept either a plain string or a fuller object. The string is quick to write, and the object carries extra settings.

The pattern first appears in CreateAgent, the call that all Managed Agents work begins with. Its body has `name`, `model`, `description`, `system`, `tools`, `skills`, `mcp_servers`, `multiagent` and `metadata` side by side at the top level. The required `model` can be written as `"claude-opus-5-6"`, or as an object of the shape `{id, speed?, effort?, inference_geo?}` when you want to set any of those three optional properties.

It appears again in CreateSession, which needs both `agent` and `environment_id`. A string `agent` means the newest version of that agent. An object picks one version:

```json
{ "agent": "agent_abc123", "environment_id": "env_abc123" }
```

```json
{
  "agent": { "type": "agent", "id": "agent_abc123", "version": 4 },
  "environment_id": "env_abc123"
}
```

The first body uses whichever version is latest, and the second uses version 4.

The third case is `predefined_agents`, an optional list of other agents inside the agent's `multiagent` field. In a `multiagent_20261001` config, `workflows` and `subagents` each accept this list when enabled, with 20 entries as the ceiling. Three forms can be mixed in it:

```json
"predefined_agents": [
  "agent_abc123",
  { "type": "agent", "id": "agent_def456", "version": 4 },
  { "type": "self" }
]
```

In this list, the `version` of a `{type: "agent"}` entry is optional.